**Q: I want to use `UpdatedAt` in my Go service to spot real changes to Claude Tag credentials. Will no-op updates bump it?**

It depends on whether the request carries the secret. In the Claude Tag API (beta, for Claude Enterprise organizations), a request that changes nothing performs no write. The exception is a request that sends a credential's secret: it moves that credential's timestamp every time, even when nothing else differs.

So a newer `UpdatedAt` on a credential can mean only that a caller sent the secret again. If your own service includes the secret on each call, it will keep moving the timestamp itself. The field is `UpdatedAt` in the Go and C# SDKs, `updatedAt` in Java and PHP, and `updated_at` otherwise.